Guests at a hotel group ask a concierge agent for nearby restaurants, and Mei, who maintains it, wants to see what place its web searches are localized to.

The Anthropic Terraform provider (public beta) exposes that setting in the `anthropic_beta_agent` data source, which retrieves a Claude Managed Agents agent. Inside `tools.agent_toolset_20260401.configs.web_search`, the `user_location` attribute is described as "Approximate user location for search result localization." It is a nested block of four String fields:

```text
tools.agent_toolset_20260401.configs.web_search.user_location
  city      (String)
  country   (String)
  region    (String)
  timezone  (String)
```

Mei reads `city`, `region`, `country` and `timezone` to learn the approximate location configured for the agent's search results. Every one of the four fields is read-only, so the data source shows her the values and takes none as input.